**Q: My Claude agent runs with adaptive thinking, and reasoning from earlier turns seems like dead weight. Can I strip it?**

Context editing on the Claude API has an edit for exactly that, `clear_thinking`, which removes thinking blocks from prior turns. A thinking block is often a means to an end, such as reasoning that leads to a tool call, and intermediate tokens like that add to the input of later turns if left alone. Context editing is a beta feature, enabled with `context-management-2025-06-27`. Don't confuse this edit with its sibling `clear_tool_uses`, which targets older tool results instead. Clearing has a caching cost as well: each clear invalidates the prompt cache from the edited point forward.